Sometimes a Claude Code plugin can't work alone because it calls a skill or an MCP server that a second plugin provides. Its author can record that reliance and also state which versions of the second plugin were tested, by writing a semantic-version range like `~2.1.0` or `^2.0`. Claude Code's name for the second plugin is a plugin dependency, and the range attached to it is called a version constraint.